# Three case studies in MCP authentication for Claude Managed Agents

An agent that calls an OAuth-protected MCP server authenticates either with a user's token kept in a vault or with a workload authorization grant (WAG). WAG is part of agent identity and is based on the Workload Authorization Grant draft specification (draft-carleton-workload-authz-grant). With it, the agent appears to the server as itself instead of as you, and nobody on your side creates, stores, or rotates a token or secret.

**Case 1: an inbox assistant.** The agent reads Priya's email and drafts replies for her. It acts for one specific user, so Priya's token belongs in a vault. WAG is the wrong fit.

**Case 2: a triage agent.** The agent sorts every new support ticket as it arrives and works on behalf of no single person. This is the situation WAG was designed for. The helpdesk MCP server's documentation confirms WAG support, and the agent declares that server among its MCP servers, so both technical prerequisites are met. The organization still has to request access at claude.com/form/workload-authorization-grants, because the feature is in beta and available by request.

**Case 3: the same triage agent, a different server.** Here the server's documentation does not confirm WAG support. The agent's role suits WAG, but the feature works only with a server that supports it. A team that runs the server itself can add support for accepting the grants.

**Conditions that apply whenever WAG is chosen.** It runs on the Claude API in beta with the `managed-agents-2026-04-01` beta header. It is not eligible for zero data retention (ZDR), except for self-hosted Managed Agents under Legacy ZDR. Sessions are stateful resources, and their transcripts persist until you delete them.